Two developers building a Claude-powered quest-dialogue generator for a game have spent days debating the form of their quality test: standalone script or test suite. Neither has looked at which prompts it will contain. They are arguing over the less important question.

For an eval of a Claude app (input examples, a way to run the app on each, and a way to grade each output), the exact shape matters much less than two judgments by its owner. She should look at the inputs and say these are the cases she cares about. She should look at the grades and say they measure the right thing. The `/claude-api build-eval` command in the `claude-api` skill asks for approval of the inputs and the grading method, and fits the runner to their existing code.